**Discarding a mismatched authorization response in MCP**

Suppose a client put `af0ifjsldkj` in its authorization request and the redirect after login and consent returns another value, or none. The client should throw that response away. The value being compared is `state`, which the authorization server returns next to the authorization `code` in the HTTP OAuth flow of the Model Context Protocol (MCP, version 2026-07-28). Servers that implement RFC 9207 add a third parameter identifying the issuer, named `iss`.